Information stored in one of your connected apps won't inform Claude's work on a shared board, because Claude draws on the board's own contents there. This is a launch limitation of Claude Whiteboards, which is in beta. If a launch plan depends on details kept in a connected app, add those details to the board so that Claude has them to work from.